A short page does not prove that the Compliance API Activity Feed is exhausted, since it can return fewer than `limit` activities while more remain. The reliable stop signal is `has_more` equal to `false`. Until then, older entries are reached by sending the latest `last_id` back to Anthropic's endpoint:

```text
GET /v1/compliance/activities?after_id={last_id}&limit=100
```

Moving the other way, to the previous page, uses `first_id` in the `before_id` parameter. The two cursors, `after_id` and `before_id`, cannot be combined in one request.